**All my MCP servers are in-cluster Services. Any gotchas when I list them as routes in the tunnel's Helm values?**

Check your Service CIDR. Some managed Kubernetes distributions allocate it outside the standard private ranges, so routes to in-cluster Services may need `gateway.config.upstream.allowed_ips` added to `values.yaml` to pass upstream IP validation. The advice is the same for both install modes of the Anthropic Helm chart for MCP tunnels (Claude Platform, research preview), and the "Upstream IP validation" topic describes the setting. Routes themselves map a name to an address. The `hello-mcp` sample MCP server, itself an in-cluster Service, uses this one:

```yaml
gateway:
  config:
    routes:
      echo: http://hello-mcp:9000
```